**Q: My impression is that Claude in Linear is for one-off requests, and repeating chores like our weekly update stay manual. Correct?**

No. Linear's Claude Marketplace listing says that recurring workflows can be automated, and it puts this under the heading "Reduce routine coordination." The listing gives the range as running "from reviewing incoming issues to preparing weekly updates," so the weekly update you mention is one of its own two examples, and reviewing the issues that come in is the other. Linear is the product development system that the listing marks "Powered by Claude," intended for engineering, product, and design teams planning and building software together.